Devon runs internal tools at a game studio that tried Claude in a trial organization before creating its main one. He has switched the Slack assistant on in the main organization, yet mentions still return "Claude Tag has been turned off for your Claude organization".

Claude Tag serves a Slack workspace through a pairing, the link between that workspace and a Claude organization, and the studio's workspace may still be paired to the trial organization. Devon checks which organization holds the pairing. If it's the wrong one, an Owner in that organization can revoke the pairing so that the workspace can be paired to the right one. Revoking deletes the workspace's Claude data, and the deletion can't be undone. If the right organization already has **Enable Claude Tag in Slack** on and the message persists, Devon contacts the account team to confirm that Claude Tag is enabled for it.